`verifyZoomSignature` checks a Zoom webhook's signature in the Zoom plugin's orchestration guide for Claude. It reads the `x-zm-request-timestamp` and `x-zm-signature` headers, builds `v0:{timestamp}:{rawBody}`, takes an HMAC-SHA256 hex digest with the webhook secret, adds a `v0=` prefix and compares the result with the header. The body comes from `req.rawBody`, or `JSON.stringify(req.body)` as a fallback.

```ts
export function verifyZoomSignature(req: Request, secret: string): boolean {
  const ts = String(req.headers['x-zm-request-timestamp'] || '');
  const sig = String(req.headers['x-zm-signature'] || '');
  const rawBody = (req as any).rawBody || JSON.stringify(req.body);
  const msg = `v0:${ts}:${rawBody}`;
  const expected = `v0=${crypto.createHmac('sha256', secret).update(msg).digest('hex')}`;
  return sig === expected;
}
```